# Guessing versus asking: timesheet data in payroll-prep

The payroll-prep skill in Anthropic's Small Business plugin pairs bad and good ways for Claude to handle doubtful inputs. Three pairs cover hours and rates.

## A shift with no clock-out

The bad version supplies an estimated punch:

```
Marcus, Thursday: 6:40 AM – 3:10 PM (estimated out, matches his usual)
8.0 regular hours
```

According to the skill, nothing it could do is more damaging. The paycheck passes as normal and goes unchecked, so an underestimate leaves the employee working for free and an overestimate leaves the owner overpaying without ever knowing. In the good version, Claude states that Marcus clocked in at 6:40 AM with no clock-out, lists the hours as unknown, excludes that entire shift from his gross pay, and asks the owner what he actually worked.

## Lunch breaks on an uploaded sheet

Assuming the hours are gross and subtracting 30 minutes a day is the bad approach, because nobody can tell by looking whether lunch is already netted out. Breaks could end up removed twice or never. For five people over two weeks, half an hour daily totals 25 hours. The good approach is one question to the owner about whether the sheet already takes out lunch, consistent use of the reply, and a note in the run sheet saying which way it went.

## A rate that moved

Reading USD 32.00 from the record, using it and mentioning nothing is the bad case. The good case tells the owner that Luis reads USD 32.00 this period against USD 29.50 last, a difference of USD 100 a week, and asks whether it is a raise or a bad entry. Both explanations are common, and pay corrections are miserable to unwind.